# Worked example: finding the organization and agent behind a Claude Tag request

An engineer runs a gateway registered as `https://gateway.example.com` under Claude Tag's Federated agent access. While debugging, she captures the identity token from a request made in a single Slack channel and wants to see which agent sent it.

**Step 1: decode the payload.** The token is a JSON Web Token (JWT), and its claims sit in the middle segment. That segment is base64url, so she skips `base64 -d`, which often fails on it:

```bash
python3 -c 'import base64,json,sys; p=sys.argv[1].split(".")[1]; print(json.dumps(json.loads(base64.urlsafe_b64decode(p + "=" * (-len(p) % 4))), indent=2))' "$TOKEN"
```

**Step 2: take stock of the claims.** She sees `iss` set to `https://identity.anthropic.com/agents` and `aud` set to the one-element array `["https://gateway.example.com"]`. Also present are `sub`, `iat`, `nbf`, `exp`, `jti`, `tenant`, `agent_id`, a `profile_id` beginning with `capp_`, `platform` with the value `"slack"`, `slack_workspace_id` and `slack_channel_id`. She ignores any opaque claims beyond those.

**Step 3: split the subject.** With made-up IDs, the relevant lines read:

```json
{
  "sub": "wimse://identity.anthropic.com/org/org_01Hx7rQkPzT9sN3mVbJw2eYd/agent/cagt_01Mz4kVnXr8TqWb2pLsJ7hYe",
  "tenant": "org_01Hx7rQkPzT9sN3mVbJw2eYd",
  "agent_id": "cagt_01Mz4kVnXr8TqWb2pLsJ7hYe"
}
```

The organization ID follows `org/` and matches `tenant`. The agent ID follows `agent/` and matches `agent_id`.

**Step 4: treat the result with care.** Decoding verified nothing about the token. Before she adds this subject to a rule, she confirms that it starts with her organization's **Subject prefix**. She also allows for the chance that several channels share the agent, in which case a rule pinned to its subject accepts tokens from all of them.